A graduate student writing about programmers and AI wants evidence on whether a command-line coding agent is used differently from a chat website. Anthropic's research on software development impact, as cited in the Claude Code ROI guide in the `anthropics/claude-code-monitoring-guide` repository, offers a direct comparison.

The research found that 79% of Claude Code conversations were automation tasks, versus 49% on Claude.ai. The guide cites two further figures on the form of these conversations. Feedback loop interactions, meaning iterative development and debugging, made up 35.8%. Directive conversations, meaning direct task completion, made up 43.8%.

For his citation, the figures belong to Anthropic's research rather than to the guide's own sample data. The guide links to the study at https://www.anthropic.com/research/impact-software-development.